**Our custom role in Claude Enterprise says "Grant withheld," and a colleague sees "Action required" on the Grants page. What do these mean, and can we sort it out ourselves?**

These labels tell you that the grant, the program that Anthropic issued to your organization, isn't in effect for a role or is on hold. You can start on it yourselves. Open Organization settings > Grants, find the section for your grant, and read its requirements. They vary by grant and can include data retention or a member cap. Fix whichever requirements aren't met.

If you find nothing to fix on that page, contact your Anthropic account team.